Priyanka writes tests for an internal admin tool at a game studio. The tool removes key configurations, and she needs a realistic canned reply for her mock server so the tests never touch the live organization.

The tool calls the Claude API's Delete External Key endpoint, `DELETE /v1/organizations/external_keys/{external_key_id}`. An example HTTP 200 response, whose External Key ID begins with `ekey_`, looks like this:

```json
{
  "id": "ekey_01AbCdEfGhIjKlMnOpQrStUv",
  "external_key_id": "ekey_01AbCdEfGhIjKlMnOpQrStUv",
  "type": "external_key_deleted"
}
```

Her mock can return this body with status 200. It has three fields: `type`, fixed as `"external_key_deleted"`; `external_key_id`, the ID of the deleted External Key; and `id`, which is deprecated and always equal to `external_key_id`. Her assertions should target `external_key_id`.